**Selecting text and opening links by keyboard in Claude Code**

Someone working in Claude Code's fullscreen mode who wants to select text or follow a link from the keyboard got dedicated keys in version 2.1.348, dated December 15, 2026. The first step was to bring up a selection cursor while the prompt was empty, done with `Shift+Left`. Opening whichever link sat under that cursor was the job of `Ctrl+]`.